The owner of a bicycle shop wants Claude to fill in reorder forms online. He asks what checks that Claude sticks to his request, and which sites he should begin with.

Claude Cowork's built-in browser, in the Claude desktop app, runs the same safeguards as the Claude in Chrome extension. These include checks that review Claude's actions against what the user asked for. The threat Anthropic names is prompt injection, where instructions hidden in a web page try to redirect Claude.

According to Anthropic, the measures "meaningfully reduce the risk but can't eliminate it." For that reason it recommends starting on sites you trust. For the shop owner, that means beginning with a distributor site he knows well. Anthropic describes the safeguards in its Claude in Chrome blog post and points users to its safety guide for more.